# Troubleshooting: an inbox cleanup in Claude in Chrome

These entries cover Gmail cleanups run with Claude in Chrome, the browser extension that scans an inbox and lists unwanted email for review.

**Claude has no inbox to work in.** Check whether you are logged into Gmail. The extension operates inside your own Gmail session, which is where it reads email content, sees sender information and checks which messages were opened. Log into your Gmail account before you start the Claude in Chrome session.

**You need another tab while the scan is running.** Switch to it. Claude continues scanning in the background when you move to other tabs. The condition is that Chrome itself stays open, so leave the browser running until the work is done.

**You missed the moment when the list was ready.** Turn on notifications in the extension settings. Claude then alerts you when it finishes a task or needs your approval, and a desktop notification appears once the cleanup list is ready to review.

**The scheduled cleanup did not run.** A scheduled run is set up in Claude Desktop, and it works only while your computer is awake with Claude Desktop and Chrome both open. Check these points:

- The computer was awake at the scheduled time.
- Claude Desktop was open.
- Chrome was open.
- The scheduled task contains your cleanup prompt plus a line asking Claude to use Claude in Chrome.
- The task is set to require your computer.